Limited preservation outside a customer-managed encryption key (CMEK) means Anthropic may keep specific records under Anthropic-managed encryption in narrow cases. Where the law requires retention, an example is material reported to NCMEC under 18 U.S.C. § 2258A. Where there is exigent risk of serious harm, examples are CBRNE weapons development, offensive cyberattacks, and imminent threats of violence.